For a help page aimed at branch staff, a credit union's developer needs a list of which Claude options employees can still edit after the Slack setup is locked. Claude Tag read-only mode, part of the beta Claude Tag API for Claude Enterprise organizations only, settles each one. The rules cover channels, group direct messages, workspaces, and the Slack defaults (Claude Tag's **Slack** page in claude.ai).

| Setting | Manual change while the mode is on |
| --- | --- |
| `enabled` (whether Claude is on) | Refused |
| `guest_policy` | Refused |
| `instructions` or `model` | Refused, unless made in Slack on a group direct message |
| `environment_id` | Refused, except to start or stop using a self-hosted runner pool |
| `reply_mode` | Allowed |

The first two rows have no exception, not even for an organization owner. An allowed edit can replace a value set through the API.